**Questions from users about Claude Docs, Slides, and Design**

*I am on the Free plan. Do I have Claude Docs, Claude Slides, and Claude Design?*

Yes. When Anthropic announced in its changelog that the three had come out of beta, it said that they were available on every plan, and it named Free as one of those plans.

*Are they still beta products?*

No. Anthropic's wording was that Docs, Slides, and Design are "now out of beta," and the statement applied to all three.

*I have been using Claude Design at claude.ai/design. Where is it now?*

Claude Design has moved into Claude. It was previously a standalone product, and Anthropic has folded it into Claude itself.

*How long will claude.ai/design remain?*

Anthropic said that the standalone site stays up until December 14, 2026.

*Can I share an artifact with a person outside my organization?*

That depends on your admin. Anthropic announced that Claude users can share artifacts with people outside their organization if their admin allows it. Where the admin has given permission, external sharing is open to you, and where the admin has not, it is unavailable.

*Was external sharing announced at the same time as the end of the beta?*

It was. The changelog entry that took Docs, Slides, and Design out of beta is the same one that described sharing outside an organization, along with its condition of admin approval.